Carrying the Model Context Protocol (MCP) over a transport such as gRPC, which many in the community were asking for, depends on request and response messages being defined independently of any one transport. While payload definitions were tightly bound to JSON-RPC, nothing stood more in the way of bindings for other protocols. Removing that obstacle was the most critical motive of SEP-1319, proposed on 2025-08-08 and now in Final status.